For months, the designers of a board-game publisher debated rules with Claude in a playtest Slack channel. The game has shipped, the channel is being retired through Terraform, and the lead designer wants those conversations for a making-of article.

The developer has to export the transcripts before deleting the channel's resource block. Destroying an `anthropic_beta_claude_tag_slack_channel` resource removes the channel from Claude Tag (Claude in Slack) and deletes its settings, sessions, memory, and other Claude Tag data, with no way to undo it.

In Anthropic's Terraform provider, which calls the Claude Tag API (beta, Claude Enterprise organizations only), removal takes two applies. After the first one turns off deletion protection, check the channel in claude.ai, export the transcripts that must be kept, then delete the block and run `terraform apply` again. The transcripts name the channel by its agent ID, so that is the identifier to look for.